A newly hired drug safety specialist is building a calendar of deadlines for a medicine trial. He needs to know how long to wait before starting and how quickly bad outcomes must be reported.

According to the Section 10.6 guidance of Anthropic's clinical-trial-protocol skill (anthropics/life-sciences repository), drug studies under 21 CFR 312 require an investigational new drug (IND) submission to FDA. FDA has a 30-day review, and the study may proceed if there is no hold. Institutional review board (IRB) approval and informed consent under 21 CFR 50 are also required.

Two reporting clocks apply. Unexpected related serious adverse events (SAEs) get a 15-day safety report, and fatal or life-threatening ones get a 7-day report. Annual reports cover safety, progress, amendments and updates to the investigator's brochure (IB).